**Q: Once OAuth sign-in finishes in Claude's Office add-ins, where do the tokens live and who gets to see them?**

A: After the add-in exchanges the authorization code, in Google sign-in for Vertex AI or in MCP connector authorization, it holds the resulting access and refresh tokens in browser storage inside the Office add-in sandbox.

Each token has a limited destination. The add-in presents the access token only to the inference endpoint or MCP server it was issued for. It presents the refresh token only to the OAuth token endpoint. Each of those endpoints appears in the add-ins' network allowlist. Neither token ever reaches `pivot.claude.ai`, even though that host serves the callback page where the user copies the value to paste back into Office.